A radio station's playlist-blurb generator was written for the Claude API, where one request field tells the server to switch to another model when needed. The developer is now moving the Ruby service to AWS and wonders whether that field comes along.

It doesn't. The field is the `fallbacks` parameter, which drives server-side fallback, and Claude in Amazon Bedrock doesn't support it on the `bedrock-mantle` endpoint. The request there names its model without it:

```ruby
require "anthropic"

client = Anthropic::BedrockMantleClient.new(aws_region: "us-east-1")

message = client.messages.create(
  model: "anthropic.claude-opus-4-8",
  max_tokens: 1024,
  messages: [{role: "user", content: "Introduce tonight's jazz hour."}]
)
```

The replacement is the client-side fallback pattern, in which the application rather than the server handles the switch to another model. On this endpoint, the second model's ID also carries the `anthropic.` prefix, for example `anthropic.claude-sonnet-5`.